**Replicant MCP: An Android Server for Claude**

Replicant MCP is a plugin listed in the Claude marketplace. It is an Android MCP server, meaning a server that gives an AI assistant tools through the Model Context Protocol (MCP), and it is intended for AI-assisted Android development. Its marketplace summary names five jobs: building APKs (the package files in which Android apps are installed), launching emulators, managing devices, automating UI and analyzing logs.

According to the listing, the server provides 14 tools across 6 categories "for complete Android development automation." That description of completeness is the listing's own.

The listing also names the mechanism behind several of these jobs. Building and testing are done with Gradle, a build system. Emulators and devices are managed via ADB, the Android Debug Bridge. UI interactions are automated through accessibility services. In addition, the server captures screenshots and analyzes logcat output, logcat being Android's log stream. A developer reaches all of these capabilities through natural conversation with Claude.

Three of the 14 tools concern the user interface, and each carries the `ui-` prefix: `ui-query`, `ui-action` and `ui-capture`. Two others stand apart from the build, device and interface work by name. They are single words with no prefix, `cache` and `rtfm`, and they close the listing's tool list.